A parent whose son is studying programming asks whether learning to write code by hand still has any value when AI can produce it.

Anthropic's 2026 Agentic Coding Trends Report argues that the human role remains central even as AI capabilities expand. What changes, it says, is the kind of work: the shift is from writing code to reviewing, directing and validating AI-generated code. An Anthropic engineer quoted in the report connects that work to earlier hands-on practice: "I'm primarily using AI in cases where I know what the answer should be or should look like. I developed that ability by doing software engineering 'the hard way.'" In that engineer's account, knowing what a correct result looks like came from doing the engineering himself or herself first.